If the very first Claude request a TypeScript server makes should show up as an OpenTelemetry span, the tracing setup has to run earlier than that request. With the Anthropic TypeScript SDK, the step that must already be done is registering the tracer provider. In a server that sends a warm-up prompt at startup, for example, this line goes above the warm-up call:

```typescript
import { trace } from "@opentelemetry/api";

trace.setGlobalTracerProvider(provider);
```

`provider` is the tracer provider that the application built, such as a `TracerProvider` from `@opentelemetry/sdk-trace`.